**Worked example: a metabolism trainee audits a project idea**

Suppose a trainee in a metabolism lab proposes engineering a T cell to produce GLP-1 (glucagon-like peptide-1) for continuous supply. This proposal is the case study in the Parameter Fixation Strategy, a reference file of the scientific-problem-selection skill in Anthropic's Bio-Research plugin. The steps below apply the strategy's workflow to it.

The trainee begins with the 10-minute Parameter Inventory, which asks for six project choices (system, question, tool/method, application, timeline and resources), each labeled FIXED if it must stay or FLOATING if it could change. The skill's analysis finds two things fixed in this proposal. One is the problem, improving GLP-1 receptor agonist delivery, and the other is the solution, an engineered T cell. The inventory warns of possible over-constraint when the count exceeds two. This proposal does not exceed it, yet the skill still finds that these two fixed parameters give a poor technique-application match.

Next the inventory asks why each item is fixed, offering five answers: expertise or passion, lab resources or capabilities, advisor requirements, a belief that it is the "best" solution, or historical accident. Imagine this trainee picks passion for GLP-1 delivery and admits that the T cell is there only because the idea started that way.

That points to keeping GLP-1 delivery fixed and letting the solution float, the framing that the skill recommends for a metabolism-lab trainee who cares about GLP-1. The skill considers the T cell suboptimal because it is not designed for protein secretion. Its better options are peptide engineering to extend half-life, oral peptides, small molecules, and B cells, which offer better protein secretion.